**How does the tunnel come to trust my proxy's certificate if I go the setup token route? Just curious about the mechanics.**

In a Claude Enterprise MCP tunnel, the stack's setup component can create both a certificate authority (CA) and the server certificate for the proxy, `mcp-proxy`. It then presents the Owner's setup token to the tunnel certificate API, which is in beta, and adds the CA to the tunnel. From then on the tunnel trusts the proxy's certificate.

Treat the token carefully, because its holder can add a CA to the tunnel or revoke one. claude.ai displays it a single time, at creation. Its lifetime is 1 day unless the Owner selects 7 days under **Expires in**.